`prompts/02-gap-inventory.md` is the gap inventory prompt in Anthropic's Claude Code Migration Kit, a set of prompts, templates and scripts for large-scale language migrations with Claude Code. It is used in Step 1 of a migration and has one prerequisite: a draft RULEBOOK.md must already be committed. The order matters because the inventory's job is to record whatever the rulebook's defaults won't cover. The inventory's columns are defined by the kit's template file, `templates/inventory.tsv`.